Claude Platform credits included with a Claude Max, Ultra, or Team plan have no effect on the subscriber's usage limits in Claude or in Claude Code. They are monthly credits for building on the Claude API, delivered to a linked Claude Console organization. Claiming them neither raises nor lowers what the plan allows in Claude or Claude Code.